**One API returns 502 while the others work**

The on-call engineer at a travel booking site sees Claude Code sessions get HTTP 502 on calls to one partner API, although other calls succeed. Those sessions go through the self-hosted Agent Proxy, which supplies credentials from entries in its YAML secrets file.

The proxy refuses with HTTP 502 each request that needs a secret value it can't read. It does the same when the value is empty or contains control characters. She should confirm that the entry's value is readable by the proxy, isn't empty, and holds no control characters.

If the fix means editing the secrets file, she must restart the proxy, since it reads that file only at start. The edit deserves care: when the file doesn't parse, the proxy doesn't start at all.